Eager input streaming (`eager_input_streaming: true` on a tool) sends tool input as it is generated, and the Claude TypeScript SDK parses each input at the moment its content block closes. For a `betaZodTool` tool, the beta tool runner then checks the parsed input against the Zod schema, and `run()` is never called on input that fails, such as input with missing or mistyped fields. JSON that cannot be parsed at all rejects the `for await` iteration. A `betaTool()` JSON-Schema tool gets no runtime validation, so it must validate inside `run`.